**What was Armanino's first impression of Claude compared with the other Bedrock models?**

AJ Yawn, Armanino's Partner in Charge for Product and Innovation, said Claude caught the firm's attention right away: "Claude immediately stood out when we were looking at all of the models available on Bedrock." His comment on quality of communication was about a specific generation, the Claude 3 model family. In his words, those models "felt like the first AI models that allow you to communicate like a human." Both remarks are Yawn's own assessment, as quoted in Anthropic's customer case study on the accounting firm's use of Claude on Amazon Bedrock.